An online fitness company embeds its sessions on its site. Instructors need to open the room as host, some events require sign-up, and a few are webinars. Kofi, the developer, asks which extra credential goes with which case.

The Zoom plugin's skill for the Zoom Meeting SDK Web Client View lists four authentication parameters of `ZoomMtg.join()`. `zak`, the host's Zoom Access Key, is required when starting as host. `tk`, the registrant token, is required when registration is required. `userEmail` is required for webinars. `obfToken`, the App Privilege Token, is required from March 2026 onward.

Passing `undefined` for some optional fields can cause runtime join errors, so Kofi adds fields to `joinPayload`, his object of join parameters, only when they hold real values:

```javascript
if (userEmail) joinPayload.userEmail = userEmail;
if (tk) joinPayload.tk = tk;
if (zak) joinPayload.zak = zak;

ZoomMtg.join(joinPayload);
```